**Configuration note: guarding model choice in a Linked billing integration (Python)**

An app whose users can pick a Claude model needs to know which choices work with Linked billing, the feature that bills usage to a customer's Claude organization. Twenty model IDs are supported, and a plain Python check can hold them:

```python
LINKED_BILLING_MODELS = {
    "claude-fable-5-2", "claude-mythos-5-2", "claude-fable-5-1",
    "claude-mythos-5-1", "claude-fable-5", "claude-mythos-5",
    "claude-mythos-preview", "claude-opus-5-6", "claude-opus-5-5",
    "claude-opus-5", "claude-sonnet-5-6", "claude-sonnet-5-5",
    "claude-sonnet-5", "claude-haiku-5-5", "claude-haiku-4-5-20251001",
    "claude-opus-4-8", "claude-opus-4-7", "claude-opus-4-6",
    "claude-sonnet-4-6", "claude-opus-4-5-20251101",
}
LINKED_BILLING_BETA = "user-profiles-billing-2026-10-01"

def supports_linked_billing(model_id):
    return model_id in LINKED_BILLING_MODELS
```

Two entries carry a date suffix, `claude-haiku-4-5-20251001` and `claude-opus-4-5-20251101`, so the exact-match check above needs those full strings.

The second constant is the beta header value. On the Claude API it is required only when a request sends `billing_policy`, and calls without `billing_policy` can go without it.

Both values belong in configuration that is easy to edit. Claude Platform OAuth, which Linked billing is part of, is a Beta Service: prerelease software whose endpoints, parameters and behavior may change, and which might not be suitable for production use.

Some state can't be held in configuration at all. The customer approves the app, sets its monthly spend cap and unlinks it on Anthropic's pages, and after linking can change the cap or unlink at https://platform.claude.com/keys/linked-platforms. None of this passes through the developer's product. Notices about it go to the customer: Anthropic emails the organization's Admin and Billing members when the connection is made, when spend hits 80 percent of the cap, and when the customer unlinks.